Response inclusion control for agentic workflows belongs to the newest of three versions of Claude's web search tool, `web_search_20260318`. If what you want is dynamic filtering, meaning results filtered by code before they reach the context window on Claude 4.6 and later models or Claude Mythos Preview, the earliest version that has it is `web_search_20260209`. For plain searching with neither addition, the basic version is `web_search_20250305`. The version string goes in the tool's `type` field.